**We have backend jobs running on Zoom's REST API and a teammate wants to move everything to MCP. Does the Zoom plugin's guidance warn against anything here?**

It does. The design-mcp-workflow skill in the partner-built Zoom plugin, found in anthropics/knowledge-work-plugins, names three common mistakes, and your teammate's plan risks the first two. One is using MCP for deterministic backend jobs that should stay in REST. Another is treating MCP as a replacement for all API design. The third is ignoring client transport support and auth requirements, which matters for whichever parts do move to MCP tool calls. Keeping some work in REST fits the skill's workflow, which routes hybrid tasks to both `zoom-mcp` and `rest-api`.